Initial deployment time fell by roughly half in early use cases across Cresta and its partners, Cresta reported in an Anthropic article dated October 5, 2026. The number is approximate and concerns initial deployment in those early cases. Cresta attributed the reduction to its natural language agent builder, which runs on the Claude Agent SDK and is named Conductor.